**A story generator with unpredictable output**

Tunde is building a reading app that requests fiction from Claude. His prompt is "write a short story about a character who discovers a hidden talent," and the results are hard to lay out on screen because no two have the same shape.

That prompt lets Claude go in countless directions. It might write 200 words or 2,000 words, focus on one character or introduce five, and the story structure can vary wildly. Adding specific guidelines shapes the output to match Tunde's needs much more closely. Claude Academy's Claude with Amazon Bedrock course uses this very story prompt to show the technique, with guidelines like these:

```
Write a short story about a character who discovers a hidden talent.

Guidelines:
1. Keep under 1,000 words
2. Include a clear action that reveals the character's talent
3. Include at least one supporting character
```